**How proxy impersonation becomes possible**

Posing as your proxy, the routing component that receives tunnel traffic inside your network, would let an outsider read the Model Context Protocol (MCP) request payloads meant for your private servers. For MCP tunnels on Claude Platform, currently a research preview, that attack becomes possible when two things fall into the same hands. One is a TLS private key of yours. The other is the tunnel token. Because the combination exposes request contents, handle each of them as a high-value secret.